Step 1 of the `/demand-received` skill, in Anthropic's claude-for-legal litigation-legal plugin, is reading the demand. It tells Claude to extract the sender (entity, signer, and counsel if an outside firm signed), the recipient entity or person at the company, the delivery method, and the date received versus the date signed. Claude also pulls out the demand type, the specific asks and when they are due, the facts alleged, the legal basis cited, the threats made, and the settlement-communication framing.